Three routes lead to a working desktop-control integration with Claude's `computer_toolset_20260801` toolset. A developer can process each tool call in application code, or start from an integration supplied by a partner. The third route is a ready-made class in the Claude SDKs for Python and TypeScript, currently in beta, called the computer toolset class. The last two are the recommended places to begin.